**The "last run" time ignores a test run**

Chen, a research assistant, triggered his lab's weekly literature digest by hand this morning to test it. The digest arrived, but the status page he built still shows last Monday as the latest run, and he suspects a caching bug.

The value is correct. The digest is a Claude Managed Agents deployment (beta), an agent with a cron schedule, and his page reads `schedule.last_run_at` from the deployment object. That field is the time the most recent scheduled run actually started. Manual runs do not update it. It stays null until a scheduled run completes, so a new deployment that has only been run by hand shows null. The value is preserved after the deployment is archived.

```json
"schedule": {
  "type": "cron",
  "expression": "0 9 * * 1",
  "timezone": "UTC",
  "last_run_at": "2026-03-16T09:00:09Z"
}
```

Labelling it "last scheduled run" makes his page accurate.